**The default `repo` scope on Claude Desktop's local GitHub connector**

The `repo` OAuth scope, requested by default when the built-in GitHub connector's entry has a client ID, grants read and write access to the repositories the user can reach. Admins of Claude Desktop on third-party inference should not rely on the scope alone to keep sessions read-only. A broad scope belongs with `readOnly` or a restrictive `toolPolicy`:

```json
{
  "name": "GitHub",
  "server": "github",
  "clientId": "YOUR_APP_CLIENT_ID",
  "readOnly": true
}
```

What the token itself can do is limited by a narrower `scope` list or by a GitHub App with minimal permissions.